A front-end developer at a language school has built a staff browser that moves forward through a Workspace's people. To support going back, she keeps every earlier page in memory, and the code that tracks them has grown tangled.

She can ask the Claude API for the earlier page instead. The List Workspace Members endpoint accepts `before_id`, an optional query parameter holding the ID of an object that acts as a pagination cursor, a marker of position in the list. When it is provided, the endpoint returns the page of results immediately before that object.

```bash
curl "https://api.anthropic.com/v1/organizations/workspaces/$WORKSPACE_ID/members?before_id=$CURSOR" \
    -H 'anthropic-version: 2026-10-21' \
    -H "Authorization: Bearer $ANTHROPIC_API_KEY"
```

For her Back button, `$CURSOR` is the `first_id` of the page currently on screen, so that one value replaces her stack of cached pages.